**Message threads: the problem they address**

Message threads are a beta capability of the Claude Messages API in which the server holds a conversation for a short time. Without one, every turn of a long chat or an agent's tool loop means uploading, validating and tokenizing the whole conversation again. With one, the first request carries the full conversation and each later request carries only the messages added since the previous response. The feature is switched on with the `thread` field on `POST /v1/messages` and the `message-threads-2026-08-12` beta header, which goes on every request of the thread.